**Q: Setting up a staging container for our Java service that calls Claude. Which values does the SDK's logging switch accept, and which one is noisier?**

The Anthropic Java SDK turns on logging through an environment variable named `ANTHROPIC_LOG`, so the setting belongs in your container's environment. Setting it to `info` enables logging. Setting it to `debug` is the noisier option and gives you more verbose output.

```bash
export ANTHROPIC_LOG=info
```

For the extra detail, use this instead:

```bash
export ANTHROPIC_LOG=debug
```

One way to use the two levels in staging is to run with `info` day to day, then change the value to `debug` when you are investigating a particular Claude API call and want more output.